The `.worktreeinclude` file, which lists gitignored files for Claude Code to copy into new worktrees, applies to every worktree that Claude Code creates with git. That covers worktrees started with the `--worktree` flag, worktrees for subagents, and parallel sessions in the desktop app. The exception is a `WorktreeCreate` hook, which replaces Claude Code's default `git worktree` logic: with the hook configured, copy the files inside the hook script.